**The `role_member` resource in Zoom Phone scopes**

`role_member` is the resource that Zoom Phone's granular OAuth scopes use for phone role membership. The Zoom plugin's `granular-scopes.md` reference, in Anthropic's knowledge-work-plugins repository, ties it to three endpoints: Add members to roles (`phone:write:role_member`), List members in a role (`phone:read:role_member`) and Delete members in a role (`phone:delete:role_member`). Each scope is listed once with `:admin` and once with `:master`.

```
phone:write:role_member:admin
phone:read:role_member:admin
phone:delete:role_member:admin
```